**Tracing on the Anthropic managed Google Cloud offering**

*New to this, sorry. My team says we use "Claude Models on Google Cloud (Anthropic managed)". I want to see what our requests and agent sessions are doing in our monitoring tool. Is that possible there?*

Yes, through OpenTelemetry tracing. OpenTelemetry is a vendor-neutral standard for recording traces, where a trace is the full record of one request and each step inside it is called a span. On Claude Models on Google Cloud (Anthropic managed), tracing is available for Messages API requests and for Managed Agents sessions alike, and every model is supported. You view the traces in the observability platform you already have, where they help with debugging failed or slow requests and tracking token spend and latency.